Fourteen tools, all sharing the prefix `commonroom_`, appear under a single plugin in the Claude marketplace. Three of them are named for objects: `commonroom_list_objects`, `commonroom_create_object` and `commonroom_update_object`. Two are named for segments, `commonroom_create_segment` and `commonroom_update_segment`. Also among the 14 are `commonroom_get_catalog` and `commonroom_submit_feedback`. The plugin that lists these tool names is the Common Room connector for Claude.